**Q: If I remember correctly, the fake INC-2031 incident in Anthropic's On-Call Kit is one where nothing paged at all and a person just noticed something odd. Is that right, and what broke?**

Yes. INC-2031, a fictional test-fixture thread in the anthropics/oncall-kit repository, portrays a silent CI (continuous integration) failure. It opens with the invented character Jordan Lee reporting that "a change that must fail unit tests just merged green" and that no alert fired that they could see.

Priya Shah, the fictional responder, names the root cause as "skip-filter over-match after refactor": the filter that decides which tests to skip matched too much once the code had been refactored. The fix was to revert that filter, and after the revert the count recovered.